**Checklist: Auditing Admin Access in a Claude Enterprise Organization**

Admin permissions reach members along a chain: a custom role grants them, groups are assigned to the role, and members belong to the groups. An audit follows that chain in either direction.

**From permission to people**
- [ ] Open Organization settings > Roles and record the admin permissions that each custom role grants.
- [ ] Open Organization settings > Groups to see which groups are assigned to each role and who is in them.
- [ ] Flag every role with Identity & Access set to Manage. Holders can edit roles and groups, their own role included, which makes this the only way a custom-role member can increase their own access. Confirm that only trusted security and IT administrators hold it.

**From a person to permissions**
- [ ] Find the member on Organization settings > Members and note their groups.
- [ ] Look up the roles that those groups are assigned to.

**Where to correct a finding**
- [ ] Identify the group type. Manual groups and groups synced from an identity provider through SCIM can both be assigned to custom roles. Membership of a manual group is edited in Claude's organization settings, while membership of a SCIM group is edited in the identity provider.
- [ ] With parent and child organizations, review role assignments in each child, since every child configures roles and spend limits independently. One child's clean result says nothing about another's.
- [ ] Before editing membership, remember that groups and SCIM sync live at the parent and are shared. Removing someone from a group, or resyncing, propagates to all child organizations under that parent.